Sketching the traffic flow for a brewery's batch-tracking assistant, a developer labels the proxy's port "TLS" and plans a certificate for the bare domain. Both details need correcting for MCP tunnels on Claude Platform, which are in research preview.

The `mcp-proxy` container listens on `:8080` using plain WebSocket. The handshake known as inner TLS takes place within that WebSocket stream, using the server certificate at `/data/tls.crt`. Anthropic verifies this inner handshake against the certificate authority (CA) registered in the Claude Console.

The server certificate also has to carry `*.<tunnel-domain>` in its Subject Alternative Name (SAN). The manual Docker Compose install puts both the domain and the wildcard in an extension file, `data/tls.ext`:

```
subjectAltName = DNS:${TUNNEL_DOMAIN},DNS:*.${TUNNEL_DOMAIN}
```

The shell fills in `TUNNEL_DOMAIN`, a value such as `abcd1234.tunnel.anthropic.com`, when the file is written.